**Q: When did HCLTech team up with Anthropic, and what status did it get?**

Anthropic announced its partnership with HCLTech on October 21, 2026. With that announcement, HCLTech, a global technology company, joined the Claude Partner Network as a Global Premier Partner, which is the network's top tier. Anthropic said HCLTech would build agentic solutions on Claude for its clients through a dedicated Anthropic Business Unit and Center of Excellence, embed Claude in HCLSoftware products, and integrate Claude and Claude Code into AI Force, the platform HCLTech uses to run IT services for clients.